An internal admin panel lets staff pause the API key used by a newsletter-publishing agent. To pause, it updates the key's Claude Managed Agents vault credential so that the secret can't be inserted anywhere, and it gets a 400 back. A second attempt that sends `null` fails the same way.

The credential is of type `environment_variable`, and its `injection_location` object says whether the real secret replaces the sandbox placeholder in request headers, bodies or both. At least one location must stay enabled. A create or update that would disable both returns 400:

```json
"injection_location": { "header": false, "body": false }
```

An explicit `null`, for the object or for either field, also returns 400; an unwanted field should be omitted. Since updates merge, sending `{"header": false}` to a header-only credential fails too. The response always returns both `header` and `body` with resolved values, so the panel can display the actual state from it.